**Q: A colleague told me Blackthorn Forge MCP does both sign-up forms and email campaigns. Is she right, and what exactly is covered?**

She is right. Blackthorn Forge MCP, Blackthorn's MCP server for running Salesforce events from Claude, has one group of tools for each. The form tools build registration forms, add questions to them and create managed dropdowns. The email and audience tools browse templates, list segments/audiences (the groups of people a campaign can target), schedule campaigns and pull performance metrics. As an example of the form tools, Blackthorn suggests asking Claude to "Add a dietary-restrictions question to the registration form."